**Server chart is deployed. How do sandboxes come back?**

*Kubernetes restore of self-hosted Claude Managed Agents. I assumed that upgrading the server chart brought everything back up.*

The server chart starts only the server, so that you can correct the restored records first. Sandboxes have their own chart. Start any workers that you stopped, then run this from the old archive's top directory:

```bash
helm upgrade cma kubernetes/chart --namespace cma -f cma-values.yaml --wait
```

Deploying the sandbox chart restarts the dispatcher. Repeat the command for every environment, using that environment's Helm release name, namespace, and sandbox values file.

Copy any files that you need beforehand. This step permanently deletes the `/workspace` files of sessions created since the backup, even with idle cleanup off.